An internal help-desk bot's identity service answers requests from the office network but not from the public internet. The developer wants the bot to call the Claude API using tokens from Idira Secure Workload Access (SWA), exchanged through Workload Identity Federation.

Anthropic needs the SWA trust domain's public keys. A federation issuer in `discovery` mode needs a public issuer, so that mode doesn't suit an issuer Anthropic can't reach. The keys then have to be given to Anthropic through one of the other JWKS source modes, which are the alternative ways of supplying public keys.

To test reachability, request the trust domain's OpenID Connect discovery document from outside the network with no credentials. Its address is the `oidc_discovery_url` value under `jwt.discovery_endpoints` in the Secrets Manager API's trust domain response.